A recruiter is packaging her method for writing job descriptions and asks a basic question: how will Claude know to use it, if Claude has not yet read the whole thing?

The answer lies in the YAML frontmatter of the skill's SKILL.md file. A skill is a folder of instructions for Claude, and Anthropic's "Complete Guide to Building Skills for Claude" says skills use progressive disclosure, a three-level system for loading content. The frontmatter is the first level, and it is always loaded in Claude's system prompt. Its job is to provide just enough information for Claude to know when the skill should be used, without loading all of the skill into context. So the recruiter's frontmatter should convey when the skill applies, while the full method goes in the SKILL.md body, which is the second level.